The `-t` flag, long form `--transport`, of `evaluation.py` selects the transport type, meaning the way the script connects to the MCP server under test. The script belongs to the mcp-builder skill in Anthropic's anthropics/skills repository. Three values are accepted: `stdio`, `sse` and `http`. When the flag is omitted, the transport is `stdio`, under which the script launches and manages the server process itself.

```
  -t, --transport       Transport type: stdio, sse, or http (default: stdio)
```